Subskill 2, Decision & Notification, is the closing stage of the Prior Authorization Review Skill in Anthropic's Claude for Healthcare plugin. It loads the assessment from Subskill 1 (Intake & Assessment) and presents the recommendation for human review. It generates an authorization number if the request is approved, or documentation requests if it is pended, then creates a provider notification letter and documents a complete audit trail. The professional must explicitly confirm, reject, or override the AI recommendation.